**Design note: layout choices for a Claude Code status line**

This note weighs how much to print from a status line script, the shell command whose output Claude Code shows in a bar at the bottom of its interface.

*The row may have another tenant.* Unless Claude Code is in fullscreen rendering, notifications are drawn on the very row that holds the status line. Fullscreen rendering is the exception, because it sets aside a row for notifications alone. A design meant for use outside fullscreen rendering should therefore treat the row as shared.

*The right side carries Claude Code's messages.* On the shared row, system notifications such as auto-updates are placed at the right, and short-lived ones such as the context-low warning cycle through the same spot.

*Wide output displaces notifications.* If there is not enough room for a notification next to the status line, it drops to a row below. A wide status line leaves less room, and long output may also get truncated or wrap awkwardly, since the bar has limited width.

*More lines and more styling raise a different risk.* Splitting the content over several colored lines trades width for rendering reliability. ANSI colors, OSC 8 links and similar complex escape sequences can now and then produce garbled output when they overlap with other UI updates. Multi-line output with escape codes is more prone to this than one line of plain text.

*Decision.* The default layout is a short, single, plain line such as `project [Opus] ctx: 25%`, with colors or a second line added only where they justify that risk.